To learn from your phone that a long Claude Code task has ended, or that Claude is waiting for your decision, rely on push notifications, which Claude can send when Remote Control is active. Remote Control connects the Claude app for iOS or Android to a session on your own machine. Adding a line such as `notify me when the tests finish` to a prompt asks for one explicitly. The settings are two toggles in `/config`. Projects, where Claude coordinates parallel threads of work, can also have push notifications switched on.